**Mid-rotation question: can I list my old encryption keys in `compose.config.yaml` and drop the main key for now? This is self-hosted Claude Managed Agents on PostgreSQL.**

Neither part works. Earlier keys belong in `store.credentials_encryption_keys_retiring`, which holds the keys that the server can still decrypt with during a key rotation. That setting is environment only, so the server doesn't start if it finds it in the settings file. Pass it as `CMA_STORE__CREDENTIALS_ENCRYPTION_KEYS_RETIRING`, which has no default.

It also depends on `store.credentials_encryption_key`, so the main key must be set alongside it. On Docker Compose, the container gets only variables named in the `cma-server` service's `environment:` list. Make sure the name is there, put the value in `.env`, and run `docker compose up -d`.